Replacing the text at `/formatting_standards.md` in a Claude Managed Agents memory store (public beta) cannot be done by creating the file again. Because the path is taken, `client.beta.memory_stores.memories.create` in the Python SDK fails with status `409` instead of overwriting. The error is `memory_path_conflict_error`, and it carries a `conflicting_memory_id`. The operation meant for an existing memory is `client.beta.memory_stores.memories.update`, which is addressed by the memory's `mem_...` ID and accepts new `content`.